Staff at a diagnostic lab keep copying text from other companies' tools into Claude and back again. They ask Farid, their administrator, to link those tools directly and to let them search company knowledge from Claude. The lab's Claude Enterprise organization has accepted Anthropic's Business Associate Agreement (BAA), and Farid wants to know how far it reaches.

Two Claude Enterprise features match the requests: MCPs / Connectors, and Enterprise Search, also called "Ask Your Org." Both are available to use. For both, however, sending data to third parties through the feature isn't covered under Anthropic's BAA.

Enabling them also puts a duty on Farid. Administrators who enable these features are responsible for ensuring that their workforce uses them in compliance with applicable legal obligations. He should tell staff plainly that data sent to a third party by either route falls outside the BAA.